Say a Claude Managed Agents (beta) agent is described as one that searches the web for answers. That description needs the web, so the Java toolset should switch search on. Each web tool has its own config, which means fetch can remain disabled:

```java
var toolset = BetaManagedAgentsAgentToolset20260401Params.builder()
    .addConfig(BetaManagedAgentsWebSearchToolConfigParams.builder().enabled(true).build())
    .addConfig(BetaManagedAgentsWebFetchToolConfigParams.builder().enabled(false).build())
    .build();
```

The change is one value passed to `.enabled(...)` on `BetaManagedAgentsWebSearchToolConfigParams` or `BetaManagedAgentsWebFetchToolConfigParams`. Jobs with no stated need for the web leave both at `false`.